Long jobs are the norm on the render farm that Aisha looks after. Her Go worker needs a way to check in while it is busy with an agent's job, and her admin panel needs a button that halts a job someone no longer wants.

Both actions are beta methods in the Anthropic Go SDK under `client.Beta.Environments.Work`, which covers self-hosted work. `Heartbeat` sends POST /v1/environments/{environment_id}/work/{work_id}/heartbeat, and `Stop` sends POST /v1/environments/{environment_id}/work/{work_id}/stop.

```go
// hbParams is an anthropic.BetaEnvironmentWorkHeartbeatParams
beat, err := client.Beta.Environments.Work.Heartbeat(ctx, workID, hbParams)

// stopParams is an anthropic.BetaEnvironmentWorkStopParams
stopped, err := client.Beta.Environments.Work.Stop(ctx, workID, stopParams)
```

The string after `ctx` is the work item's ID in both cases, not the environment's ID. `Heartbeat` returns its own type, `*anthropic.BetaSelfHostedWorkHeartbeatResponse`, while `Stop` returns `*anthropic.BetaSelfHostedWork`.